A junior copywriter now gets decent first drafts from an AI in minutes and asks her mentor what her job is if the drafting is handled.

Joe Stych, Zapier's Head of Product Marketing, gave an answer when Anthropic's Zapier Q&A asked how he reviews Claude Cowork's output. For homepage concepting, he looks at what Cowork produced, gives directional edits, and lets it regenerate, a loop he called "lightweight but deliberate." According to Stych, the hard part now is judgment. He named three things it involves: knowing when a line sounds wrong, catching a bad metric before it ships, and noticing when messaging drifts from what the product actually does. Those are checks the copywriter can run on each draft before sending her edits back for another version.